**One checklist for two Google Cloud deployments?**

A payroll software vendor generates long onboarding manuals with `claude-sonnet-5-5` for two customers, one on each of Google Cloud's Claude offerings. The team wants cut-off manuals to continue where they stopped, and hopes a single setup checklist will do.

Resumable Messages fits: a stopped response can return a resumption token, which a later request sends to continue the turn. It is in beta (header `resumption-2026-10-08`) on both offerings, but the vendor needs two checklists.

- **Claude Models on Google Cloud (Anthropic managed):** a request can end after 30 minutes with no token, so set `server_timeout_minutes` from 15 to 29.
- **Claude Models on Google Cloud (Google managed):** prompt caching brings rules on field order or a fixed `max_tokens`, the Google Cloud project scopes the token, batch prediction jobs neither receive nor send tokens, and message threads are unavailable.